A notification reading "Claude is waiting" under the title "Claude Code", and a Ping sound, are the two alerts in the example Notification hook configuration of the claude-automation-recommender skill from the claude-code-setup plugin. The message is displayed by `osascript -e 'display notification "Claude is waiting" with title "Claude Code"'`, attached to the `idle_prompt` matcher for when Claude awaits input. The sound is played by `afplay /System/Library/Sounds/Ping.aiff`, attached to the `permission_prompt` matcher for permission requests. Both commands appear in the skill's `hooks-patterns.md`.